"Which method gives me the backlog?" asks a new hire at a moving company. The quoting service already has a status check that reads a Claude agent's activity, and she has been searching for a separate call to use when recovering from a dropped connection.

One call in the Java SDK's beta namespace covers both jobs for Claude Managed Agents:

```java
client.beta().sessions().events().list(session.id()).autoPager()
```

For polling, the status check loops over it and handles each event, for example with `System.out.println(event.type() + ": " + event);`. For reconnecting mid-session, the recovery code loops over the same expression and stores each past event's id in a `HashSet<String>`, so live events already seen can be skipped. The order matters in that second use: the client opens `streamStreaming(session.id())` first and lists the history while the stream buffers.